**Minimal Python SDK snippet for adding a billing token to a Claude Tag Bundle? Unsure where the Bundle ID belongs.**

Pass the Bundle's `capp_` ID as the first positional argument, and read the secret from an environment variable:

```python
import os
import anthropic

client = anthropic.Anthropic()

secret = os.environ["BILLING_API_KEY"]

credential = client.beta.organization.claude_tag.bundles.credentials.create(
    "capp_011CZkZjLP1cWxj5EtMmdgbq",
    display_name="Billing API",
    allowed_hosts=["billing.example.com"],
    auth={
        "type": "bearer",
        "headers": [{"name": "Authorization", "value": f"Bearer {secret}"}],
    },
)

print(credential.id)
```

The printed value is the credential's own ID, which starts with `apc_`. Keep it, because later requests about this credential need it. `ANTHROPIC_API_KEY` must hold an Enterprise Admin API key with the `write:claude_tag` scope, and the Claude Tag API is a beta for Claude Enterprise organizations only. Anyone who can work with Claude where the Bundle is attached can have Claude use this token, so limit its access.